Aisha, a student building her first Zoom App, made her own certificate on her laptop to save time, and she wonders whether that will do. She also left one health-check address on plain HTTP.

Neither works, according to the Zoom Apps security guide in the partner-built Zoom plugin (anthropics/knowledge-work-plugins). HTTPS is required for all endpoints, with TLS, the encryption protocol behind HTTPS, at version 1.2 or higher. HTTP must redirect to HTTPS. The SSL certificate must be valid, and a self-signed one will fail.

For work on her own machine, the guide notes that ngrok provides HTTPS automatically for local development. For the deployed app, Aisha needs a valid certificate, a minimum of TLS 1.2, a redirect from HTTP to HTTPS, and no endpoint left on HTTP, including the health check.